Querying and changing Salesforce records are handled by a single skill in the Cirra AI Salesforce Admin plugin on the Claude marketplace. A query can be given as raw SOQL or stated in natural language, and optimized queries are built with selectivity analysis. Insert, update, upsert and delete operations on records are covered too, as is merging duplicate groups. The listing names this data and SOQL expert sf-data.